Devon heads business development at a firm that makes deal-tracking software. A client showed him a set of AI skills that pull S&P Capital IQ data into company profiles and deal summaries, and he wants to propose working together. He has no contact name and doesn't know where such a proposal should go.

Those skills belong to the S&P Global plugin, a partner-built entry in Anthropic's anthropics/financial-services repository on GitHub. Its README gives two routes for general questions, feedback or partnership inquiries: email commercial@kensho.com, or open an issue in the repository. A partnership proposal falls squarely within what that address is meant for, so Devon can send his message there. A colleague who simply has a question about the plugin, or a comment on how a skill turned out, can use either the same email address or a new issue in anthropics/financial-services.